Moving from the Claude API to Google Cloud is on the roadmap of a sports-league app whose agent enters match scores on federation websites. The lead engineer asks whether the move will force a different model.

It will not. The agent relies on the browser use tool (`browser_toolset_20260801`), and one model list holds for the Claude API, Claude Models on Google Cloud (both Anthropic managed and Google managed) and Microsoft Foundry (hosted on Anthropic). On these platforms the tool is available through the Messages API with:

- Claude Fable 5.2, Fable 5.1 and Fable 5
- Claude Mythos 5.2, Mythos 5.1 and Mythos 5
- Claude Opus 5.6, Opus 5.5, Opus 5 and Opus 4.8
- Claude Sonnet 5.6, Sonnet 5.5 and Sonnet 5
- Claude Haiku 5.5

Other platforms, including Microsoft Foundry (hosted on Azure), have their own lists.